Farah built an agent in Python that works through a queue of support tickets. Somewhere in the middle of a long shift, its conversation history fills the context window, and she has been restarting it by hand.

SDK-based automatic context compaction addresses this. Set with the `compaction_control` parameter on the Python SDK's tool runner (Anthropic SDK 0.74.1 or later, Python 3.11 or higher), it monitors token usage per turn. When a configurable threshold is exceeded, it injects a summary prompt, clears the history and resumes with only the summary, so the task can run past the typical 200k token limit.

The model matters. The Claude Cookbook tutorial "Automatic context compaction" (November 24, 2025) recommends server-side compaction for Opus 4.6, which needs no SDK-level configuration. The SDK version is useful with older models, or when a different, cheaper model should write the summaries.